**Claude web search: launch availability**

Claude's web search, the feature that lets Claude search the internet to inform its responses, had a limited rollout on its launch day, March 20, 2025. It was offered as a feature preview to all paid Claude users in the United States. Anthropic said at the time that support for users on the free plan and for more countries was coming soon.